**What happens to telemetry if my Agent SDK process gets killed mid-run?**

Anything still sitting in the batch buffer is lost. With the Claude Agent SDK, telemetry is exported by the Claude Code CLI subprocess, which buffers OpenTelemetry data and ships it periodically. If your process is killed before the CLI shuts down, the buffered portion never reaches your collector.

There is a second, separate loss window: on a clean exit the CLI attempts a flush, but a short timeout bounds it, so a slow collector can still cost you spans. Lowering the export intervals shrinks both windows. The variables are `OTEL_METRIC_EXPORT_INTERVAL`, `OTEL_LOGS_EXPORT_INTERVAL` and `OTEL_TRACES_EXPORT_INTERVAL`.